**I've reviewed plenty of flux commentary that just repeats the number in words. Does the variance-commentary skill in anthropics/financial-services tell Claude to avoid that?**

It does. In the commentary table of this month-end-closer skill, the Driver column is defined as one sentence explaining a line's movement from underlying activity, "not a restatement of the number." The rule is that a driver explains why the line moved, not what the number did. The skill illustrates the difference with an example pair. The preferred wording is "Cloud spend up $1.2M on incremental GPU reservations for the May launch." The rejected wording is "Cloud spend increased $1.2M (18%)." The first names a cause, the GPU reservations. The second gives only an amount and a percentage, which the table's variance columns already show.